# Zoom Meeting Scopes Compared: With and Without a `:master` Variant

The granular OAuth scopes reference in the partner-built Zoom plugin (Anthropic's knowledge-work-plugins repository) lists scope strings for each Zoom API endpoint. A scope can carry an `:admin` or `:master` suffix, and endpoints in the same group do not always offer the same suffixes. Every scope in this table is listed unsuffixed and with `:admin`, and the last column shows whether `:master` is listed too.

| Group | Endpoint | Scope | `:master` |
|---|---|---|---|
| Past meetings | List past meeting instances | `meeting:read:list_past_instances` | Yes |
| Past meetings | Get past meeting details | `meeting:read:past_meeting` | No |
| Past meetings | Get past meeting participants | `meeting:read:list_past_participants` | No |
| Past meetings | List past meetings' Q&A | `meeting:read:past_qa` | No |
| Invitation | Get meeting invitation | `meeting:read:invitation` | Yes |
| Invitation | Create invite links | `meeting:write:invite_links` | Yes |
| Registration | Update registration questions | `meeting:update:registration_question` | Yes |
| Registration | List registration questions | `meeting:read:list_registration_questions` | No |
| Live streaming | Update a livestream | `meeting:update:livestream` | Yes |
| Live streaming | Update livestream status | `meeting:update:livestream_status` | Yes |
| Live streaming | Get livestream details | `meeting:read:livestream` | Yes |
| Live streaming | Get join token for live streaming | `meeting:read:live_streaming_token` | No |
| Live messages | Update a live meeting message | `meeting:update:live_meeting_chat_message` | No |
| Live messages | Delete a live meeting message | `meeting:delete:live_meeting_chat_message` | No |

Among the four past-meeting endpoints, only listing instances has all three forms. Live streaming runs the opposite way, with three of its four endpoints listing `:master` and the join token as the one that does not. Neither live message endpoint has a `:master` form.